**The app's language changed, but Claude's spoken language did not**

Picking a new display language for the Claude app leaves the voice language as it was, because the two are separate. One way to change the spoken language is to ask Claude to switch while a voice conversation is under way, keeping in mind that non-English languages are in beta. The setting that controls it for Claude voice mode is reached by opening Settings > General, finding Voice > Language, and choosing a language.